`CLAUDE_RUNNER_CHECKOUT_PATH`, used by the Claude Code self-hosted runner, changed in version 2.1.319 so that each repository in a session gets its own folder. A folder name already taken in the session gets `-2`, `-3` and so on at the end. The same release removed the runner's end-of-session upload of a session's debug log; a failed session's log stays on the runner host unless `--remove-session-state` is set.